**Troubleshooting: a session in a Claude smart report has no summary**

*Applies to:* smart reports on Claude Enterprise plans. Smart reports analyze how a team uses Claude and are off by default.

*Symptom:* Clicking a workstream normally opens its sessions ranked by cost, each with a one-paragraph summary, the product used, the date, and the output type. Some activity in your report has no summary.

*Likely cause:* Claude identified those sessions as involving a restricted topic. Such sessions are used only for aggregate analysis, and the report shows no session summary for them.

Three of the seven restricted categories illustrate what can trigger this:

- **Health and medical.** A session about therapy, medication, pregnancy, medical leave, substance use, or physical or mental health belongs here.
- **Personal life.** Conversations about family, relationships, personal finances, personal legal troubles, or other non-work life fall in this category. Personal conversations are also reported without individual sessions or names.
- **Harassment, whistleblower, or legal.** This covers harassment or discrimination complaints, whistleblower reports, and privileged legal content about the workplace.

The other four categories are protected characteristics, union activity, political or religious views, and sentiment about people. Sessions identified under them are handled the same way.

*Can the summary be restored?* No. Aggregate-only handling is one of two privacy guardrails in smart reports, and both are permanently on with no setting to turn them off.

*Can a custom question retrieve the same information?* Not on these subjects. The other guardrail prevents custom questions about restricted topics, so writing a question aimed at those subjects is not a workaround.